**Q: I've been treating log-leave in the claude-for-legal employment plugin as an FMLA-only tool. Is that all it handles?**

No. FMLA is one of four leave types that the log-leave skill asks about. In the `employment-legal` plugin of Anthropic's claude-for-legal repository, the skill's intake prompt puts the choice this way:

> Leave type: FMLA / state leave (which state) / USERRA / ADA accommodation

An employee's leave can therefore be logged as FMLA, as state leave, as USERRA, or as an ADA accommodation. For state leave, you also name which state. Claude then takes the leave type, together with the state where the employee works, and looks up the applicable entitlement in the jurisdiction table of the plugin's `CLAUDE.md` configuration file.